**Q: I spent a long time configuring roles and settings in Claude for Government Web. Those migrate automatically when we move to Claude Desktop, right?**

They don't. Roles and administrative settings aren't copied from Claude for Government Web. Your administrators set up the Claude for Government admin portal themselves, and the place to begin is the setup wizard.

What can be brought over is user content: each user can copy their own conversations and projects with the Claude for Government Web import. That import doesn't bring roles or admin settings with it, so plan time to configure them again. The admin portal opens in a browser at your Claude for Government address followed by `/gateway`, and it isn't part of the Claude Desktop app.